To confirm each session that its Windows network fence holds, Anthropic Sandbox Runtime (srt) makes test connects as the sandbox account and will not start should one escape. It tries the account's own token, then copies with lowered integrity, each of those on two sockets: one created before the token is assumed, one after. This check runs in `initialize()`. Sometimes the token given to a sandboxed command does not allow a lowered copy to be assumed. That case is not counted as a failure; the attempt is reported as not made, under the residual named `lowered-integrity-unprobed`.